Tool search became on by default on 2026-09-08 for Claude Desktop deployments using the Claude API, Amazon Bedrock, Bedrock Mantle, or Google Vertex AI (there with Claude 4.5 and newer models), as long as no custom base URL was set. The reason was that v1.49585.0 no longer suppressed Claude Code's experimental features on those deployments. Nothing changed for gateway deployments, Foundry deployments, or the same providers reached through a custom base URL. Where the new default applied, administrators no longer needed `toolSearchEnabled` to switch the feature on.